Priya is building a desktop assistant that connects to remote Model Context Protocol (MCP) servers. It can keep credentials securely, and she wants logins that renew themselves without asking the user again. She wonders why the Authorization Server needs to be told that her app can handle this.

SEP-2207 (OIDC-Flavored Refresh Token Guidance, created 2026-02-04, Final) gives the reason. OAuth 2.1 requires clients to register the grant types they support. A client that doesn't support the `refresh_token` grant either cannot store refresh tokens securely or has no mechanism to use them.

Priya's app intends to use refresh tokens and can store them safely, so it SHOULD include `refresh_token` in its `grant_types` client metadata. It MUST NOT assume that this guarantees a refresh token, because the Authorization Server keeps its discretion. The SEP is a historical record, and the current MCP specification is authoritative.